A developer who wants Anthropic to tell a customer's Claude API requests apart from other traffic doesn't have to send identifying information about that customer. How much to send is the developer's choice, because no field is mandatory, and a body of just `{}` is accepted. The call that accepts it is `POST /v1/user_profiles`, which creates a user profile and returns it along with an ID that starts with `uprof_`.